**Q: Someone mentioned Rocket Money's "third way engineering." What are the other two ways, and what's the third?**

Aaron Dignan, Rocket Money's VP of Product & AI, told Anthropic that most people are either "agent-pilled" or programmatically stuck in the past, and that neither is right. Third way engineering, the company's name for its philosophy, sits between those two. Dignan explained it by imagining ASI (artificial superintelligence) arriving tomorrow. Such an intelligence would not cancel a streaming subscription by hand in the browser again and again; it would notice the pattern and write code to automate it. Rocket Money tries to behave as if that intelligence were already here, letting the agent do only the job it needs to do, which is fixing the programmatic part when it breaks.